# Observing a workflow run from two vantage points

A workflow, in Claude Managed Agents (beta), is a program that the primary thread's agent writes and the server then runs. The run creates session threads, and a client can observe them from two places.

The first is the primary thread, the session-level stream at `/v1/sessions/{session_id}/events/stream`. There the client sees each run thread's lifecycle events, the run's `workflow_run.*` events, and tool calls waiting on the client, which the server cross-posts as it does for any child thread. Prompts are not shown there.

The second is the run thread's own stream, `/v1/sessions/{session_id}/threads/{thread_id}/stream`. The prompt written by the workflow is the thread's first `agent.thread_message_received` event. It names the primary thread in `from_session_thread_id` and comes without `from_agent_name`. Client logic should not parse its wording, which the API does not guarantee.

Catching that early event takes care. A thread stream omits whatever happened before the connection, so history must come from a list call. Yet a list made immediately after `session.thread_created` may return nothing, as the server writes the thread's first event only afterward. Connecting before listing closes the gap, and comparing IDs removes the overlap. In Python:

```python
with client.beta.sessions.threads.events.stream(
    thread.id,
    session_id=session.id,
) as stream:
    listed_ids = set()
    for event in client.beta.sessions.threads.events.list(
        thread.id,
        session_id=session.id,
    ):
        listed_ids.add(event.id)
        print(event.type)
    for event in stream:
        if event.id in listed_ids:
            continue
        print(event.type)
```

Events written before the connection come from the list. Later ones come from the stream, and any event that both return is printed once.